Each time a translator uploads a manuscript to a book-localisation platform, a fresh run of the company's Claude agent should begin, using the definition that was set up earlier. In Claude Managed Agents that run is a session. The PHP SDK starts it with `$client->beta->sessions->create()`, which points at things that already exist: the agent by ID and version, and the environment by ID.

```php
$session = $client->beta->sessions->create(
    agent: ['type' => 'agent', 'id' => $agent->id, 'version' => $agent->version],
    environmentID: $environment->id,
    asyncTools: ['type' => 'enabled'],
    title: 'Quickstart session',
);
echo "Session ID: {$session->id}\n";
```

`$agent` was returned by `$client->beta->agents->create()` and `$environment` by `$client->beta->environments->create()`. In production the upload handler uses the stored agent ID and does not create an agent per request. The new session's identifier, `$session->id`, is what the platform passes to `$client->beta->sessions->events->send()` to deliver a user message.